**I'm new here. Where do I get a key for reading and writing our Claude Desktop configuration over the API?**

You need an Admin API key, and the Primary Owner is the person who creates it. The steps are:

1. Sign in at claude.ai as the Primary Owner and switch to the organization of your Claude Desktop deployment.
2. Open **Organization settings > API** and click **Create key**.
3. Give the key a name and choose its scopes: `read:desktop_config` for reading the configuration, `write:desktop_config` for replacing it.
4. Copy the key before you leave the page, because it can't be viewed again.

Requests send the key in the `x-api-key` header. Storing it in an environment variable such as `ANTHROPIC_ADMIN_KEY` lets terminal commands refer to it by name.